A product manager at a logistics startup has a spreadsheet of eight model setups with a price and an accuracy score for each, and she cannot tell which rows are worth keeping. A Pareto frontier chart sorts this out, and the Claude Cookbook notebook "Cost Optimization on the Claude API" (published August 9, 2026) builds one in Python.

Each configuration becomes a point: cost per 10k tasks on one axis, mean pass count across its trials on the other. The frontier is a staircase showing the best pass rate available at or below a given cost. To compute it, the notebook sorts configurations cheapest first and keeps each one that raises the best mean pass count seen so far. A point in the shaded "dominated" region costs more than some frontier point without scoring higher, so she can drop those rows.